A research lab's background assistant keeps forgetting that Dr. Okafor prefers short summaries, and it restarts a half-finished literature review each morning. Her engineer needs a way to store both kinds of knowledge without bloating every wake-up.

Anthropic's guide "Building always-on agents" describes two memory types for this. User notes hold what the agent has learned about the person, such as role, preferences, or corrections. They can start as one file and move to several small files as they grow. Task progress is one file per ongoing task, covering what's done and what's left, so any new run (one period of work) can pick up where the previous one stopped.

For progress files, and for user notes once they are split across several files, only an index is loaded at the start of each run. The agent pulls individual files into context when it needs more detail.